`computer_toolset_20260801` is the hosted computer declaration on the first-party Claude API, as described in the README of Anthropic's computer-use-best-practices demo (anthropics/claude-quickstarts). It is a toolset: a single nameless entry that declares one member tool per action. It takes no beta header and no display size. Coordinates are in screenshot pixels, and the screenshots that the developer sends establish that frame. The declaration is:

```json
{"type": "computer_toolset_20260801"}
```